Broken Link Checker is a plugin listed in the Claude marketplace. It finds the broken links and missing images of a website. The check can cover a whole site or just one page. What comes back is a short list of repairs, so the result names the things that need fixing on that site or page.